Answering developers' documentation questions, keeping docs in step with changing code, and building software in-house are the three jobs for which one documentation company uses Claude, according to an Anthropic case study. A customer-facing assistant handles the questions, an automated agent handles the synchronization, and Claude Code supports the engineering team. The company is Mintlify, which provides a developer documentation platform to businesses such as Coinbase, HubSpot and Perplexity.